# Briefing: what Claude may and may not touch on the Word path

**Subject.** Anthropic's `k12-lesson-plan-creation` skill builds lesson documents from one content file, `lesson.json`. On the Word path, a renderer turns that file into Word documents block by block. The skill sets firm limits for this path.

**Edits.** Claude is told never to write layout code and never to edit a generated document directly. Each change is made in `lesson.json`, and the documents are re-rendered. The renderer scripts in `scripts/` are off limits: Claude is not to open, cat, head or grep them, since `rendering/docx.md` fully specifies how they behave.

**Styling.** Three `theme` fields, `primary`, `title_size` and `body_size`, apply to every document. Color is kept minimal so that the pages print cleanly in black-and-white, and neither sections nor phases get colors of their own.

**Print safety.** Markdown pipe tables are forbidden in favor of the `table` or `data_table` block, and a number line is a `number_line` block, never a string of digits. Whatever the teacher displays is recorded in the lesson plan's Materials and phase script. A student page holds only what is printed on it.

**Artifacts outside the pipeline.** The `lesson.json` pipeline covers pages that a student or teacher reads or writes on. Some items depend on their physical form, such as cards with exact dimensions for cutting or poster-scale type. On the Word path, such an item becomes a separate file in whichever format gives the best version, for example a print-ready PDF; on the canvas, it is one more artboard. Any content it has in common with other pages comes from `shared`, the file's registry of reused content, so the pages cannot drift apart. The file is also named in Materials.